**Q: With doc-coauthoring, Claude just looks up any project name it doesn't recognize in my connected tools on its own, right?**

No, the skill tells it to ask first. In Anthropic's doc-coauthoring skill, part of the anthropics/skills GitHub repository, this comes up during Context Gathering, the first stage, where the user supplies background for the document. When you mention entities or projects that are unknown to Claude, it is instructed to ask whether connected tools should be searched to learn more. It is then to wait for your confirmation before searching. So if you name an internal project in passing, the skill calls for a question to you, and the search follows only once you agree.